Claude's file creation feature, announced by Anthropic on September 9, 2025, produces actual files from a user's instructions. It can start from any of three points: working from data that the user has uploaded, researching information, or building from scratch. The results are files such as Excel spreadsheets, documents, PowerPoint slide decks and PDFs, made in Claude.ai and the desktop app.